# Troubleshooting: HTTP mocks that don't match Anthropic TypeScript SDK organization calls

**Symptom.** A test stubs HTTP routes for the beta `client.beta.organization` methods of the Anthropic TypeScript SDK, and some calls never hit their stubs.

**Likely cause.** The URL was guessed from the method chain. Check each stub against the real route.

**Increase requests have their own path.** The methods sit at `spendLimits.increaseRequests`, but the URL segment is `spend_limit_increase_requests`, directly under `/v1/organizations/` rather than inside `spend_limits`.

- `list({ ...params })` is GET `/v1/organizations/spend_limit_increase_requests` and returns `BetaSpendLimitIncreaseRequestsPageCursor`.
- `retrieve(spendLimitIncreaseRequestID)` is GET `/v1/organizations/spend_limit_increase_requests/{spend_limit_increase_request_id}` and returns `BetaSpendLimitIncreaseRequest`.
- `approve(spendLimitIncreaseRequestID, { ...params })` is POST to that ID path plus `/approve`, and `deny(spendLimitIncreaseRequestID, { ...params })` is POST to it plus `/deny`.

**Effective limits are nested.** `spendLimits.effective.list({ ...params })` does follow the method chain. It sends GET `/v1/organizations/spend_limits/effective` and returns `BetaSpendSummariesPageCursor`.

**Report paths use underscores.** The time-bucket reports have camelCase method names and snake_case URLs. `analytics.usageReport.list({ ...params })` is GET `/v1/organizations/analytics/usage_report`, returning `BetaAnalyticsUsageReportTimeBucketsReportPageCursor`. `analytics.costReport.list({ ...params })` is GET `/v1/organizations/analytics/cost_report`, returning `BetaAnalyticsCostReportTimeBucketsReportPageCursor`.

**Related problem: one fixture type for both decisions.** Approving and denying an increase request do not share a return type. An approval comes back as `IncreaseRequestApproveResponse`, while a denial comes back as `BetaSpendLimitIncreaseRequest`, the same type that `retrieve` returns. Give each route its own fixture type.